**An agent is only settings, so why would it share the HIPAA status?**

*As I understand it, an agent in Claude Managed Agents is a saved bundle of model, system prompt and tools. I assumed that piece would be HIPAA eligible even if running it isn't. Am I wrong?*

Your description of an agent is right, but the conclusion isn't. An agent is a reusable, versioned configuration that bundles the model, system prompt, tools, MCP servers and skills. Even so, Claude Managed Agents (beta) is not eligible for HIPAA, and that status applies to every Managed Agents sub-feature. Agent configurations are one of those sub-features, so they are not eligible either. `/v1/agents` is listed as an applicable endpoint of that status, alongside `/v1/sessions` and `/v1/environments`.